An IT coordinator at a school keeps an inventory of the add-ons that staff use with Claude. A librarian has asked for one that opens and marks up PDF documents, and before adding a row to his spreadsheet, the coordinator wants the exact names of the tools it comes with.

The add-on is pdf-viewer, a plugin in the Claude marketplace on claude.com for reading, annotating and interacting with PDF files. Its listing names nine tools:

```
list_pdfs
display_pdf
interact
read_pdf_bytes
save_pdf
poll_pdf_commands
submit_page_data
submit_save_data
submit_viewer_state
```

He can copy these names into the inventory as written. Three of them begin with `submit_`, namely submit_page_data, submit_save_data and submit_viewer_state, and interact is the only single-word name among the nine. The pdf-viewer listing gives the tools by name alongside the plugin's features, which are search, navigation, annotations, form filling and text extraction.